Seating charts from a wedding-planning app never got delivered, because the code waited for the agent's status to say that it had ended. A quick patch now delivers the chart as soon as the agent stops working, and some couples receive half-finished tables.

Both versions misread the session statuses of Claude Managed Agents (beta). A session that completes its work goes to `idle`, not `terminated`. The `terminated` status is reserved for a session that hit an unrecoverable error or was archived, so the first version waited for the wrong signal.

The patch overcorrects, since `idle` only means that the agent is waiting for input. It may want a user message or a tool confirmation, and a workflow run can still be open on an `idle` session. Before sending the chart, the app also checks whether a confirmation is pending and whether any run remains open.